Lena, a DevOps engineer, runs Claude Code on a small Alpine Linux machine where she keeps deployment scripts. Whenever she mentions a script with `@`, Claude Code finds nothing, and Claude's searches turn up no files either.

A possible cause is that the `ripgrep` binary bundled with Claude Code does not run on her system. On Alpine, she installs a system copy with the `apk` package manager:

```bash
apk add ripgrep
```

The `ripgrep` package lives in Alpine's community repository. Once it is installed, Lena sets `USE_BUILTIN_RIPGREP` to `0` in her shell environment or in the `env` block of `settings.json`, which tells Claude Code to use the Alpine package instead of its bundled binary.